**Q: My understanding is that the decision tree closing an `/ip-legal:fto-triage` run is supposed to be tailored to the findings, and the choice stays with the lawyer. Correct?**

That's correct. The freedom-to-operate triage skill in Anthropic's claude-for-legal ip-legal plugin ends with a next-steps decision tree, following the `## Outputs` section of the plugin's CLAUDE.md. There are five default branches: draft the X, escalate, get more facts, watch and wait, and something else.

The skill calls these defaults "a starting point, not a lock-in" and tells Claude to customize the options to the triage it just produced. On who decides, its wording is: "The tree is the output; the lawyer picks."